Late in a deployment, a site reliability engineer named Aiko is logged in to a bare server with a shell and curl but no application tooling. She suspects that the staging machine was given a key from the wrong Anthropic organization, and she wants to check before traffic arrives.

A single curl command against the Claude API's Get Current Organization endpoint is enough. The endpoint, `GET /v1/organizations/me`, is documented in the beta section of the Claude API reference and retrieves information about the organization associated with the authenticated API key. With the server's key in the `ANTHROPIC_API_KEY` environment variable, she runs:

```bash
curl https://api.anthropic.com/v1/organizations/me -H 'anthropic-version: 2026-10-21' -H "Authorization: Bearer $ANTHROPIC_API_KEY"
```

The first header is the optional `anthropic-version` string, and the second carries the key as a bearer token. Aiko compares the organization in the reply with the one that staging is supposed to use.